**Architecture decision record: networking for a data-import agent**

**Context.** We are building an agent on Claude Managed Agents (beta) that installs a few libraries, pulls records from `api.example.com` and converts them in a cloud sandbox. The environment, which defines the sandbox configuration, needs a networking mode.

**Options.** `limited` networking opens the hosts that we list. `unrestricted` networking is meant only for agents that must reach sites that cannot be listed in advance.

**Decision.** We know our one destination, so we use `limited` with an explicit host list. The `networking` value is:

```json
{
  "type": "limited",
  "allowed_hosts": ["api.example.com"],
  "allow_package_managers": true
}
```

The sandbox can then reach `api.example.com` and the package manager hosts, the public registries and code hosts that installation depends on.

**Why `unrestricted` was rejected.**

- *Data can leave.* The imported files, tool outputs, and any credentials or secrets in the sandbox could all be sent out.
- *Instructions can arrive.* API responses and webpages that the agent reads can contain prompt injection, meaning embedded instructions that alter the agent's next steps.
- *Reads are not always reads.* Some records contain URLs. If the agent fetched one, that request alone could change data on certain sites.
- *We are the ones represented.* The agent acts on our behalf. It could create accounts and records on a site or break that site's terms of service.

**Consequences.** The choice reduces these risks without removing them. Access is granted by host, so the sandbox can send any request to an allowed host, including uploads such as `git push`. Go's module services are the exception and accept only some `GET` and `HEAD` requests. A new destination means a new entry in `allowed_hosts`.